A platform engineer at an insurance company has built a server that follows MCP, the open standard, and it works well with Claude. So far he has passed it around with a page of handwritten setup notes, and now several departments want it on their machines.

Claude Desktop supports desktop extensions, and desktop extensions can be used to deploy enterprise-grade MCP servers. That makes them the feature that matches his rollout. The Claude Help Center describes the approach in "Deploying enterprise-grade MCP servers with desktop extensions". He finds it in the Claude Desktop collection under the Desktop extensions heading, which also lists "Enabling and using the desktop extension allowlist" and "Getting Started with Local MCP Servers on Claude Desktop".